**Q: Can my federation rule match on audience alone? And if I set several matchers, is passing one enough?**

No to both. A federation rule in Workload Identity Federation for the Claude API decides which JWTs may act as a service account, and it offers four matchers: `subject_prefix`, an exact `audience`, a `claims` map of exact claim values, and a `condition` written in Common Expression Language (CEL) for complex logic. You may combine them, but at least one of `subject_prefix`, `claims`, or `condition` must be set, so `audience` can't stand alone. Every matcher that you configure has to pass before Anthropic accepts the JWT.